**I assume oncall-handoff reports write people's names out as ordinary text instead of tagging them in Slack. Correct? And what about times?**

Correct. The report template for the `oncall-handoff` skill in the claude-tag-oncall plugin requires names as plain text, with no @-mentions. The line format for open items shows this in its owner field:

```
- `<item>` — `<next step, imperative>` — `<who, plain-text name/team>` — `<thread link>`
```

Times must be absolute and must carry a timezone, so a relative phrase such as "two hours ago" does not meet the rule. The report header follows the same pattern by giving the window's start and end followed by the timezone.